The very next tool use is when a freshly written rule starts to apply, so nothing has to be restarted between creating a rule and testing it. Switching an existing rule on or off is likewise done with no restart. This immediate behavior is a listed feature of hookify, the plugin in Anthropic's claude-plugins-official repository that creates custom hooks from markdown rule files to prevent unwanted behaviors.